**Does disabling our key lock everything in the EFS bucket?**

*My understanding is that once we register our own Cloud KMS key for Enterprise Frontier Safeguards, all the bucket's contents sit behind it.*

That isn't correct. A platform using Enterprise Frontier Safeguards (EFS, in beta) on Claude models on Google Cloud, with the Terraform setting `contents = "records_transcripts_cases"`, has three kinds of data in its bucket: records (encrypted copies of prompts and responses), Safety Cases, and readable text copies of flagged prompts and responses.

Your key controls access to the encrypted records. The other two kinds, Safety Cases and readable text copies, fall outside it and rely on the bucket's own encryption. Disabling the key therefore cuts off the records, and halts end customers' requests, but gives no such protection to the cases or text copies.